**My teammate says both "missing result" errors have the same fix. True?**

*We want one retry path for the Claude API.*

They differ on what else the user message may hold.

`tool_use ids were found without tool_result blocks immediately after` means some `tool_use` IDs got no result, or a `tool_result` wasn't the first content block. Answer every `tool_use` block and place the results ahead of any text.

`was found without a corresponding ... block`, when the previous `stop_reason` was `tool_use`, is stricter. A server tool is still waiting to run, and content following your results blocked it. Send one `tool_result` per client `tool_use` block with nothing after them. First confirm the error doesn't say the tool is missing from the request, since that case takes priority.